Before approving a deployment, Samuel likes to know that the containers arriving on the cluster are precisely the ones his team reviewed. A version tag alone does not satisfy him for the pods that run Claude agent sessions.

The `cma-sandboxes` Helm chart, which installs Claude Managed Agents self-hosted sandboxes on Kubernetes, has two settings for this. Each release's notes list two digests, and he copies them into `image.dispatcherDigest` and `image.sandboxDigest`. The cluster then pulls exactly those images. When the digests are left out, it pulls them by the release's version tag. He sets both, because Helm refuses one image's digest without the other's.

Two neighbouring settings serve a different purpose. `image.registry` and `image.tag` apply only when the cluster pulls from a mirror or runs self-built images: the first names the registry both images were pushed to, and the second gives their tag when it is not the release's version.